Building a skill from scratch, improving one that already exists and measuring how well a skill performs are the three jobs of one plugin, and the JSON files it works with have documented shapes. Anyone who needs the fields of `evals.json`, `history.json`, `grading.json` or `metrics.json` finds them in `skills/skill-creator/references/schemas.md`. That reference file belongs to skill-creator, which Anthropic publishes in the GitHub repository anthropics/claude-plugins-official.